**Pinning tokens to one issuer in a C# MCP server**

Accepting tokens from exactly one issuer takes more than `ValidIssuer` in a C# Model Context Protocol (MCP) server that uses ASP.NET Core's `AddJwtBearer`. With only that setting, the issuer listed in the downloaded metadata passes too. A stricter check compares the token's issuer and the metadata's issuer with your configured `issuer` value, the authorization server's issuer identifier, and throws `SecurityTokenInvalidIssuerException` if either differs. It is assigned to `IssuerValidatorUsingConfiguration` inside `TokenValidationParameters`:

```csharp
IssuerValidatorUsingConfiguration = (tokenIssuer, _, _, configuration) =>
    tokenIssuer == issuer && configuration?.Issuer == issuer
        ? tokenIssuer
        : throw new SecurityTokenInvalidIssuerException("Unexpected issuer"),
```